A financial adviser sees five families a day and often walks in having skimmed their details minutes earlier. He asks his firm's technology team for something that assembles his preparation ahead of each appointment.

The team points to `meeting-prep-agent`, a template in the wealth-management vertical of Anthropic's anthropics/financial-services repository. It prepares a briefing pack before every client meeting. Deployed as a Claude Managed Agent behind the firm's workflow engine, it receives a steering event (the instruction sent to its session) that carries two identifiers, one for the client and one for the meeting:

```
Briefing pack for <client-id>, meeting <event-id>
```

Three leaf workers, meaning subagents that the main agent calls, do the work: profiler, news-reader and pack-writer. Only pack-writer has the `Write` tool. The pack is draft work product for the adviser to review.